**Writing a resolver that predicts a channel's effective Claude Tag settings. One "closest wins" loop for all six, right?**

That loop is correct for four of them. For `enabled`, `model`, `environment_id` and `guest_policy`, check the Slack channel, then its workspace, then the organization's Slack defaults, and take the first value that is set.

The remaining two need their own handling. `instructions` has no winner: the text of every level is joined, broadest first, with a blank line between. `reply_mode` is never taken from a broader level, since only the channel's own value counts. Your resolver should also allow for code channels and channels shared across an Enterprise Grid, which can have an additional level. These are the rules of the Claude Tag API, which is in beta and limited to Claude Enterprise organizations.